**Measuring a classifier beyond one accuracy figure**

Accuracy is the share of test examples that a classifier labels correctly. It says how often the classifier is right, but it does not say where the mistakes fall. The Claude Cookbook guide "Classification with Claude" (May 19, 2024) therefore builds its Python evaluation framework before it builds any classifier. With the framework in place, each approach to sorting insurance support tickets can be compared empirically, and the hard categories become visible alongside the overall score.

The main tool for this is the confusion matrix, a grid that counts every pairing of true label and predicted label. The guide's `plot_confusion_matrix(cm, labels)` function draws it with matplotlib, where `cm` is the matrix and `labels` holds the category names. Its axes are set this way:

```python
plt.xlabel("Predicted Labels")
plt.ylabel("True Labels")
plt.title("Confusion Matrix")
```

A row thus stands for the category that a ticket really belongs to, and a column for the category that the classifier chose. The two agree on the diagonal, which holds the correct predictions. A count anywhere else is an error. The cell in the Billing Disputes row and the Billing Inquiries column, for instance, counts disputes that were labeled as inquiries.

Random guessing shows what a matrix looks like when nothing has been learned. Across 10 categories it is expected to reach roughly 10% accuracy. The guide's sample run scored 0.16 on 68 test tickets, and its predictions were spread over all categories with no meaningful pattern. A structured classifier should produce a much stronger diagonal, which indicates that it is telling categories apart and not guessing.